Microsoft 365, Salesforce, Box, FactSet, S&P Global and Morningstar are among the connectors already available in Claude. Another 23 join them for advisory work: Schwab, Vanguard, BlackRock, Invesco, Capital Group, Franklin Templeton, MSCI, Addepar, Black Diamond, Envestnet Tamarac, Orion Advisor Solutions, 55ip, Conquest Planning, MoneyGuide, Wealth.com, CAIS, iCapital, Wealthbox, Zocks, Jump, Nevis, FINNY and Flourish Financial. That set of 23 appears in the connector table of the README for Claude for Financial Advisors, Anthropic's advisor plugin.